On his first day using his firm's Claude setup, a junior associate needs to know how to open a client file, see which files exist, move between them and step away from all of them.

The `matter-workspace` skill in the product-legal plugin of Anthropic's `anthropics/claude-for-legal` repository covers these jobs with five subcommands. Its arguments take the form `<new | list | switch | close | none> [slug]`, where the slug is a matter's short name.

```
/product-legal:matter-workspace new <slug>
/product-legal:matter-workspace list
/product-legal:matter-workspace switch <slug>
/product-legal:matter-workspace close <slug>
/product-legal:matter-workspace none
```

`new` creates a matter and runs a short intake. `list` shows matters with their status and an active flag. `switch` sets the active matter, and `close` archives one. `none` detaches from any active matter so that work happens at practice level only. These subcommands apply when matter workspaces are enabled.